"Meet Claude Duet: Your Proactive Agent for Work" is the title of an Anthropic webinar that was scheduled as a live session for Dec 17, 2026, running from 11:00 AM to 12:00 PM PT. The presenters were to be the team that built Claude Duet, Anthropic's app in which Claude acts as a proactive agent. The hour was planned to close with live Q&A.